**Mapping a group to a tier with no models or a $0 limit**

Members on a seat tier with no allowed models, or with a spend limit of $0, would be unable to use Claude for Government. For that reason an admin can no longer map a group to such a tier, although mappings of this kind made earlier were kept. The refusal comes from the Admin Console's Group mappings page, following a breaking change in release 2026.11.03.1.